More than 60 legal connectors had been added by October 28, 2026, counting from the launch of Claude for Legal; Bloomberg Law, Filevine, Ivo, Legora, and Patlytics are on the list. Connectors let a legal team pull in its playbooks or research sources without manual document uploads. Anthropic's view is that its interactive legal tools perform best when linked to systems a team already relies on, and users can also ask Claude to tailor them to the team. Those tools are the Claude for Legal artifacts.